**The `name` field in WorktreeCreate input**

`name` is the field that Claude Code adds to the common input fields when it calls a WorktreeCreate hook, the hook that runs when Claude Code creates a worktree. It holds a slug identifier for the new worktree. The user may specify the slug, or Claude Code may generate one automatically, with a result like `bold-oak-a3f2`.

```json
{
  "session_id": "abc123",
  "transcript_path": "/Users/.../.claude/projects/.../00893aaf-19fa-41d2-8238-13269b9b3ca0.jsonl",
  "cwd": "/Users/...",
  "hook_event_name": "WorktreeCreate",
  "name": "feature-auth"
}
```